Developers who want to see the everyday habits of Anthropic's own engineers when they work with Claude Code are the audience for one particular Code with Claude session. Its description opens with the line "See how Anthropic engineers actually use Claude Code day to day." That session is titled "How we Claude Code", and it draws on Anthropic's internal way of configuring a repository for the tool.